**Remote MCP: what's it for?**

Remote's listing in the Claude marketplace names five uses for Remote MCP, the connector that links AI tools to Remote's global employment infrastructure. It can be used to query workforce data in natural language, build compliance dashboards, plan reorgs (reorganizations), audit contracts, and automate HR workflows. These are the listing's claims about the connector. They draw on the areas that the listing says Remote operates: contracts, payroll, compliance, legal entities, org structure, and time off.